A difficulty-router sends each request to a model according to a predictor of how hard the request is. For Claude models, such a router can be priced only on the full traffic distribution. Evaluated on a hard subset, it defeats itself: everything routes to the big model, and the routing overhead is paid for nothing. Even on the full distribution, its savings are paper-only until the predictor has been tested.